Hosted on Azure and Hosted on Anthropic are the two hosting options that Microsoft Foundry offers for Claude models. An administrator deploying Claude Desktop on 3P (third-party) with Microsoft Foundry picks one of them while configuring the model deployment in Microsoft Foundry. Whichever option is selected, Anthropic operates the Claude models and handles conversation data as an independent processor for Microsoft. Use of Claude through Microsoft Foundry is subject to Anthropic's data use terms.